How much an item can be discounted, the lowest acceptable price and break-even for a sale are questions Etsy sellers may ask. One skill is meant for all three: it works out the largest discount a listing can take while a chosen profit or margin is kept. That skill is find-discount-limit, part of the Claude marketplace plugin Sale & Profit Check for Etsy.